**Why 4 seconds for the second refresh attempt?**

*The replay window for Linked billing refresh tokens is 30 seconds. Why does Anthropic's Python sample give up so early?*

In Linked billing (Claude Platform OAuth beta), a lost refresh is one that might have worked without a usable answer reaching you. The sample resends the identical request exactly once, and only if no more than `SECOND_REQUEST_DEADLINE_SECONDS = 4` seconds have passed since the first.

The short limit leaves the second request time to arrive within the 30 seconds. It also has to stay below the 10-second read timeout: a request that timed out is already past the deadline, so it is never resent.

If the deadline has gone by, or the second attempt gets no answer or any status other than `200`, the sample raises `RefreshOnHoldError`. The stored `on_hold` mark stays, blocking further sends of that token.